**Q: How can I tell whether a termination-review memo was written with a legal database connected?**

Look at the **Sources:** line of the reviewer note. Before emitting its memo, the `termination-review` skill in the employment-legal plugin (Anthropic's claude-for-legal repository) runs a research-connector pre-flight. This checks whether Westlaw, CourtListener or any firm-configured research MCP is reachable for the session.

If no connector returned results during the jurisdiction research, or none is configured at run time, Claude records that in the Sources line. The skill's sample wording begins `not connected — cites from training knowledge`. Claude is told not to put a standalone banner above the memo, and the per-citation `[model knowledge — verify]` tags remain inline.